# Decision guide: what to ask Claude when evaluating a research paper

Claude in Claude.ai supports several kinds of scrutiny of a published study. The right request depends on what you hold and what you plan to do with the answer.

**You have the manuscript and its raw data, and you want to know whether the conclusions hold.**
Ask for a full statistical verification. Claude reads the manuscript, pulls out every statistical claim, and runs each analysis again on the data files you provided, which reveals whether the data backs what the authors concluded.

**The numbers have been checked, and you wonder about the visuals.**
Continue the conversation with a figure check. Claude compares graphs, charts and tables with the raw values in order to catch misrepresentations or errors. For example: "Check that all bar heights, error bars, and data points in Figure 2 match the actual data values. Show me any discrepancies."

**You will be reading other papers whose raw data you can't get.**
Ask Claude to teach you the red flags, meaning warning signs that deserve investigation. They include inconsistencies in methodology, numbers that are suspiciously round, and statistical choices that don't fit the study design. After a verification, you might write: "Based on what we found here, teach me what warning signs I should look for when reading other papers in my field."

**You need to tell the authors what went wrong.**
Request reviewer comments. Claude can recast the statistical or methodological problems it found so that they state clearly what must be corrected and encourage the authors on how to fix it. The aim is for authors to understand the problems without getting defensive.